The `commands/` and `agents/` directories of the sample `code-quality` plugin each hold one Markdown file per component. This plugin is the standard example in the plugin-structure skill of plugin-dev, in the GitHub repository anthropics/claude-plugins-official. It has three command files and two agent files:

```
commands/lint.md
commands/test.md
commands/review.md
agents/code-reviewer.md
agents/test-generator.md
```

Neither directory has subfolders in this Claude Code plugin example.